`thinking.block_binding` has to appear on the allowlist of any gateway that forwards only known fields to the Claude API, and so does the `thinking-binding-controls-2026-08-01` beta in the `anthropic-beta` header. Without both entries, the gateway's users can't choose `"drop_block"`, one of the two ways to handle thinking that fails the prefix check (the test for unchanged history on models with preserved thinking) after their own summary or cut. Allowing the field alone is a mistake too, because the setting without its beta header gets a 400 error.